In a website builder, Claude writes whole pages by calling a save-file tool whose argument is the page's HTML. The developer wants users to watch that argument arrive as it is written, without waiting for it to be held back and checked.

Fine-grained tool streaming on the Claude API fits this goal. It lets Claude stream tool use parameters, the arguments of a tool call, without buffering or JSON validation. The feature launched in beta on June 11, 2025, and at launch a request turned it on with this beta header value:

```
fine-grained-tool-streaming-2025-05-14
```

The date inside the header, 2025-05-14, differs from the launch date. Because JSON validation is skipped, the builder should check the finished arguments itself before saving the file.